**There's no Create key button on my Claude Console API keys page at all. I have a batch job to ship today. Who can unblock me, and what do I ask for?**

Go to an organization admin. The same advice applies when the button is disabled or the Console says you don't have permission. The admin has three ways to help:

1. Change your role to one that can create the Developer API key you need.
2. Change the key creation settings, which are on the Console's Security page.
3. Create a service account key for your workload.

If the batch job is shared or runs unattended, ask for the third option. A service account key suits that kind of workload because it doesn't stop working when one person leaves, and only organization admins can create one.